The link-to-evidence rule applies to any HTML results page written in addition to `report.html` during an eval hillclimb, the round-by-round tuning of a Claude app against graded cases. Under it, each cell points to its trace file wherever one exists. Transcripts, tool results and large artifacts are also kept as links. Inlined copies of them would multiply by cases x reps x rounds, where reps are repeat runs of a case, and the page would balloon.